**Self-test: true or false on Claude Managed Agents with the Python SDK**

Decide on each statement before reading the answer below it.

**1. `anthropic.Anthropic()` works only if `ANTHROPIC_API_KEY` is set.**
False. The no-argument client can also draw on `ANTHROPIC_AUTH_TOKEN` or on an `ant auth login` profile. It is the preferred form for local development. Passing `api_key="your-api-key"` is reserved for injecting one particular key.

**2. Trying a different system prompt for one session requires a new agent.**
False. The agent object holds `model`, `system` and `tools`, but the `agent_with_overrides` form of a session's `agent` parameter can replace them. The change lasts for that one session.

**3. A general-purpose assistant should get web access in case it turns out to be useful.**
False. In the built-in `agent_toolset_20260401` toolset, `web_fetch` and `web_search` are enabled only when the described job needs the web, and an open-ended job keeps them off. Each tool is toggled by an entry in `configs`, such as `{"name": "web_search", "enabled": False}`.

**4. One trace URL, with `default` in it, serves every API key.**
False. The address `https://platform.claude.com/workspaces/default/agents/sessions/{session.id}` fits a key in the Default workspace. If the key belongs elsewhere, swap `default` for the ID of its workspace.

**5. Agent and environment definitions are best kept as files in version control.**
True. The recommended practice is to sync such files with `ant apply`. The CLI then handles the control plane, meaning create and update operations, and the application handles the data plane, meaning the sessions that it runs with the stored agent ID.